Staying under 600 Compliance API requests a minute per parent organization does not rule out a rate-limit 429, because some calls are counted again elsewhere. Reading cloud-run sessions draws on the second request budget of the remote session endpoints, and listing them with `order_by=updated_at` adds a lower limit for that order. Security posture calls meet that endpoint's own lower limit. Deleting a project, or one of its files, in the new projects experience draws on the delete budget. Calls for sessions run on users' machines, made through the local session endpoints, have no extra budget and use the shared limit alone.